`Content-Type`, `anthropic-version` and `anthropic-beta` are the three headers shared by curl calls to the Managed Agents Update Session operation at `api.anthropic.com`, on Claude Platform on AWS and on Google Cloud (Anthropic managed):

```bash
-H 'Content-Type: application/json' \
-H 'anthropic-version: 2026-10-21' \
-H 'anthropic-beta: managed-agents-2026-04-01'
```

They declare a JSON body, the API version and the Managed Agents beta. Their values stay the same on all three platforms, while the base URL, authentication and workspace handling change.